**Someone told me Tribe AI built a working prototype for a huge retailer overnight. Did that happen?**

It did, by the account of Tribe AI CEO Jaclyn Rice Nelson in Anthropic's case study. A Fortune 100 retailer, which she called a global consumer brand, came to Anthropic with a high-priority, customer-facing flagship use case backed by senior leadership. Tribe met with the Anthropic sales team and went into a two-day on-site, spending the first day deep in requirements. Overnight, Tribe used Claude to build a fully functioning prototype that, Nelson said, was exactly what the customer had imagined but had never seen brought to life. The project kicked off within two months of that first conversation.